**Configuring Claude Desktop on 3P without MDM or a bootstrap server**

An organization that doesn't want to push an MDM (mobile device management) profile or run a bootstrap server, which is a server that devices fetch their configuration from, can still manage Claude Desktop on third-party (3P) centrally. Its administrators can change the settings in a browser, and neither piece of infrastructure is required. The feature that allows this is the Enterprise Admin Console. A managed profile is optional with it, but where one exists it may control certain settings or keep the device from using the console.